# Troubleshooting: Windows users still on the old Claude Desktop after IT installed a new one

**Scope:** Claude Desktop in a third-party (3P) deployment on Windows, installed from the `.msix` package, with `disableAutoUpdates` set so that IT installs new versions with its own tools.

**A user quit and reopened the app, and the earlier version came back.**
On Windows, quitting and reopening without clicking **Relaunch to update** in the sidebar can start the earlier version again. Have the user click **Relaunch to update**, or sign out of Windows and sign back in, which also moves them to the newer version.

**A user clicked Relaunch to update, and the app disappeared.**
The click closes Claude Desktop, and Windows may or may not open the newer version afterward. Opening Claude Desktop by hand gives the newer version.

**Scheduled tasks stopped running on an unattended PC.**
Check whether `installedUpdateEnforcementEnabled` is `true`. That key makes Claude Desktop restart itself when nobody clicks **Relaunch to update**. For `.msix` installs, the app closes and switches to the newest version on the device. When Windows doesn't open it afterward, scheduled tasks and other background work halt until a person opens Claude Desktop.

**The automatic restart ran, but the version didn't change.**
Windows can refuse the switch. Claude Desktop then returns on the version it already had and offers **Relaunch to update** once more. It makes no further attempt by itself until its next start, for example after someone quits and reopens it, or until you install a newer version.